An on-call developer at a fitness coaching company is told that clients tap the button to start a video call in the Flutter app and get an error right away. No picture or sound ever appears.

The fast decision tree in the Zoom plugin's Video SDK Flutter preflight runbook (GitHub repository anthropics/knowledge-work-plugins) maps symptoms to likely causes. Its entry for this case reads: "Join fails immediately -> invalid/expired token or session field mismatch."

That gives the developer two places to look. One is the session JWT token generated by the backend, which may be invalid or expired. The other is the set of session fields, `sessionName`, `userName` and role type, which the runbook says must be resolved before joining. The runbook's first quick probe, one successful end-to-end pass of token issuance and join, can confirm a fix.